**Q: Button clicks in the Zoom Team Chat chatbot example: which event, which fields?**

A click arrives as an `interactive_message_actions` event. In the Zoom plugin's Team Chat chatbot example, `handleButtonClick` reads `actionItem`, `toJid`, `accountId` and `userName` from the payload, then switches on `actionItem.value` to pick a reply. The sample cases are `option_a` ("✅ You selected Option A"), `option_b` ("✅ You selected Option B") and `cancel` ("❌ Cancelled"). A value with no matching case gets an "Unknown action" message that repeats the value.

```javascript
const { actionItem, toJid, accountId, userName } = payload;

switch (actionItem.value) {
  case 'cancel':
    await sendTextMessage(toJid, accountId, '❌ Cancelled');
    break;

  default:
    await sendTextMessage(toJid, accountId, `Unknown action: ${actionItem.value}`);
}
```